Which credential lets a script register an observability platform's OTLP endpoint for Claude spans depends on where your organization runs. On Claude Platform on AWS, the script signs its calls with AWS credentials. Claude Models on Google Cloud (Anthropic managed) calls for Google Cloud credentials. With the Claude API directly, either sign in to the `ant` CLI as an admin or present an `org:admin` token belonging to an admin-role service account. In all three cases the endpoint is added as a telemetry destination through the Admin API.